One turn in a Python chat with Claude might need a request option that the other turns lack, such as an `output_config` effort setting. A wrapper can allow this by accepting arbitrary keyword arguments and handing them on to `client.messages.create` in the Anthropic SDK. The `send` method of the user-defined `ConversationManager` class works this way through `**kwargs`, and it sets `max_tokens` to 16000 when none is given.

```python
# send(self, user_message: str, **kwargs) -> str makes this call:
response = self.client.messages.create(
    model=self.model,
    max_tokens=kwargs.get("max_tokens", 16000),
    system=self.system,
    messages=self.messages,
    **kwargs
)

# Caller, where conversation is a ConversationManager instance:
reply = conversation.send("What is 27 * 453?", output_config={"effort": "high"})
```